Credential deletion removes `data/` from the Docker Compose directory of a compromised Claude Enterprise MCP tunnel. When you reuse that directory and its `.env`, which isn't allowed after a "This is a beta tunnel" banner, one command run there stands in for the "Prepare the deployment directory" commands:

```bash
sudo install -d -m 0700 -o 65532 -g 65532 data
```

The replacement tunnel's ID and domain also need to be in `.env` before installation. They go in `TUNNEL_ID` and `TUNNEL_DOMAIN`.